**`SamplingMessage` with tool results**

A `SamplingMessage` is an entry in the `messages` array of a Model Context Protocol (MCP) `sampling/createMessage` request. Under SEP-1577, the proposal created on 2025-09-30 that added tool calling to sampling, a `SamplingMessage` with tool result content blocks MUST NOT contain any other content types. SEP-1577 is preserved as the accepted design, so the current MCP specification should be checked for authoritative requirements.